**What gets copied into the hosted Claude Agent SDK container**

To run both as a one-shot job and as a server, the cookbook's Python Claude Agent SDK research agent needs its code in the image: the `research_agent/` and `utils/` directories, plus `hosting/server.py` (the FastAPI server), `hosting/run_once.py` (the single-prompt runner) and `hosting/entrypoint.sh`. Python packages come from `hosting/requirements.txt`. In "Hosting your agent", the `research-agent` Dockerfile copies those files in and runs these two commands, the first before the code is copied and the second as its last step:

```bash
pip install --no-cache-dir -r hosting/requirements.txt
chmod +x hosting/entrypoint.sh && touch hosting/__init__.py
```